**Automatic disabling: triggers and recovery**

Automatic disabling switches off an organization webhook endpoint (Claude API, beta) without a request from you. Anthropic applies it when the endpoint returns a redirect (`3xx`), when its URL resolves to a non-public IP address, or when its deliveries keep failing. To reverse it, send an update to `POST /v1/organizations/webhooks/{webhook_endpoint_id}` with this body:

```json
{"state": "enabled"}
```

Events that Anthropic skipped in the meantime are not delivered afterward.